**Q: My prototype feeds a pre-made audio clip to ElevenLabs transcription and then to Claude. What audio work is left before real people can talk to it?**

Besides gapless playback, two audio tasks remain for a production voice assistant built with Claude and ElevenLabs. The first is microphone input: the app must record from the microphone in real time and handle audio formats and sample rates properly. The second is audio quality: it must convert between audio formats such as PCM and WAV while avoiding artifacts from encoding.

The Claude Cookbook notebook "Low latency voice assistant with ElevenLabs" also simulates user input with a generated clip, and it names both tasks as challenges beyond basic streaming. Its Python script `stream_voice_assistant_websocket.py` adds microphone recording, stopped by pressing Enter.